**How to answer a task that is waiting for input (MCP client, SEP-2663)**

These steps follow SEP-2663, the Model Context Protocol (MCP) Tasks Extension proposal created on 2026-04-27. The proposal is Final and kept as a historical record, so check the current MCP specification before implementing. A task is the asynchronous handle that a server may return for `tools/call`.

1. **Notice the status.** A task that needs the client shows `status: "input_required"`, either in a `tasks/get` response or in a `notifications/tasks` notification.

2. **Read `inputRequests`.** In a `tasks/get` response, this field, defined by Multi Round-Trip Requests (MRTR), MUST hold all of the server's outstanding requests that block the task.

3. **Skip keys already seen.** Clients SHOULD deduplicate keys across consecutive polls so the user or model never sees one request twice, and SHOULD track keys to avoid answering a request more than once.

4. **Handle each new entry as its standalone equivalent.** This is a MUST. An elicitation that arrives through `inputRequests` gets the same trust model and user-facing behavior as a direct `elicitation/create` request.

5. **Send the answers.** The client SHOULD fulfill the requests with one or more `tasks/update` calls:

```typescript
interface UpdateTaskRequest extends JSONRPCRequest {
  method: "tasks/update";
  params: {
    taskId: string;
    inputResponses: InputResponses;
  };
}
```

   `inputResponses` follows the MRTR shape, and every key in it MUST correspond to an `inputRequests` key that is outstanding at that moment.

6. **Keep watching.** After an update, the client SHOULD continue observing the task by polling `tasks/get` or through `notifications/tasks` until the task reaches a terminal state.